**Why a GEO dataset can have no SRA runs**

Not every dataset in NCBI GEO comes with raw sequencing reads; some offer processed data alone. A result of "Runs: 0" is the sign to look for, since it means raw data for that dataset may be absent from SRA. In the nextflow-development skill of the bio-research plugin (anthropics/knowledge-work-plugins), the run count comes from passing the dataset's GEO ID to the `info` command of the `sra_geo_fetch.py` script:

```bash
python scripts/sra_geo_fetch.py info <GEO_ID>
```